Correctness comes before speed in the first pass of a migration run under the Claude Code Migration Kit's rulebook. An agent that produces a faithful translation it knows to be slow may keep it, on the condition that it leaves a one-line note describing the fast version before continuing. The RULEBOOK.md template specifies the tag for that note: `PERF(port):`.